Months ago, an event planner named Imani read about an early trial version of an Anthropic app where Claude acts on its own initiative. She decided to wait. Now she wants to know whether anything has changed enough to look again.

The app is Claude Duet, and the early version she read about was its research preview. Anthropic says Claude Duet has evolved since that preview in three ways. Follow-through is better. Check-ins and suggested tasks are smarter. Integration across Claude products is deeper. These are Anthropic's own descriptions, given as part of the agenda for its "Meet Claude Duet" webinar scheduled for Dec 17, 2026, where the team planned to show the latest capabilities added since the research preview.